**Runbook review: rotating a Compliance API key**

A team submitted this draft for rotating the key behind its Claude Compliance API Activity Feed exporter:

```
1. Delete the old key.
2. Create a replacement during the grace period.
3. Clear the stored pagination cursor.
4. Deploy the replacement.
Note: skip step 1 if the key is about to expire.
```

**Steps 1 and 2: wrong order.** No grace period exists. Once a Compliance Access Key or Console Admin API key is deleted, the next request is already affected, so this draft causes an outage.

**Step 3: remove it.** Pagination cursors are scoped to the organization. One saved under the old key keeps working under the new key.

**The note: remove it.** Compliance Access Keys never expire on their own, so the old key stays live until someone deletes it.

**Missing: the key type.** State the prefix in the runbook. `sk-ant-api01-` marks an Enterprise Admin API key, called a Compliance Access Key when it holds Compliance API scopes only, and its scopes are chosen at creation. `sk-ant-admin01-` marks a Console Admin API key, whose scopes follow from when it was created. A replacement of that second type picks up the Safety Cases scopes as well if the Safety Cases API is available at the time of creation.

**Revised version:**

```
1. Create a new key with the same scopes.
2. Update the exporter to use the new key.
3. Verify that the exporter succeeds with it.
4. Delete the old key.
```

The verification step comes before deletion so that the old key is still usable if the new one turns out to lack a scope.